Encrypted copies of prompts and responses can be sent to a bucket in the customer's own cloud account while Anthropic retains neither. Those copies are Sealed Safety Data, and the arrangement is Zero Data Retention for eligible organizations using Claude's most capable models. Its name is Enterprise Frontier Safeguards (EFS), released in beta on November 23, 2026 for Claude Models on Google Cloud (Anthropic managed), Claude Platform on AWS, and Claude Platform. One exception applies: where a workspace uses Anthropic-managed storage, Anthropic holds its Sealed Safety Data, and that workspace falls outside EFS.